Black (000000) and shades of gray are the recommended defaults for titles and headings in a generated Word document, with other colors kept to sparing use. Hierarchy comes from font size, descending from title to header to body. Paragraphs get spacing through `before` and `after` values, and margins stay consistent. This advice is among the "Key Styling Principles" of docx-js.md, the `docx` library tutorial in the docx skill of Anthropic's Resume Generator demo.